Twelve months of prior fees is the standard ceiling for a liability cap, and with no limitation-of-liability clause a party's exposure under default law has no cap, according to the contract-review gotchas file in Anthropic's Small Business plugin. For a contract that lacks the clause, the file's Good example has Claude propose language under which each party's total liability "shall not exceed the fees paid or payable in the 12 months preceding the claim." Anthropic notes that the plugin is not a provider of legal advice.